**We spent months tuning per-member grants in Claude Enterprise. I figured Claude Tag would simply pick those up. Why does it look like I need to configure it again?**

Claude Tag is scoped to Slack channels rather than to members, so it inherits little from your per-member setup. Channel-scoped access is new, and your earlier per-member grants can't cover it. You configure Claude Tag fresh for each channel that gets it.

Two things from your existing setup do still apply: model access settings and the role capability. Beyond those, plan on making new decisions for each channel's scope. Claude Tag is in beta on the Team and Enterprise plans, and a Primary Owner or Owner grants the channel access and connects the tools, data, and codebases.